**Q: Our org hasn't tagged any transactions yet. Claude can just propose sensible tags like SWAP or MARKETING and build the TRES ERP rules on those, can't it?**

Not under the tres-erp-rule-suggestions skill of the TRES Finance plugin. The skill requires rules to use only data that exists. Tags must come from the tags section of the fetched data, and if no tags exist, no tag-based rules are created.

The same requirement covers the other inputs, which come from files the skill writes with data fetched through the tres-finance MCP server:

- `asset_class` names must come from the verified list in `transaction_profile.txt`, spelled exactly.
- Account UUIDs must come from `chart_of_accounts.txt`.
- Wallet identifiers must come from `wallets.txt`.